**Cache lifetime in Claude prompt caching**

The prompt cache in the Claude API, which holds processing work for reuse by follow-up requests, lives for 5 minutes by default. Caching is therefore useful only when the same content is sent again within that timeframe, a pattern that many applications follow. For workloads that need more time, a 1-hour cache duration is also available, and it carries a higher cache-write price than the default.